**I built my MCP server with the TypeScript SDK and want to test it in Claude over ngrok. How do I get it to accept the tunnel's hostname?**

Pass the hostname in the `allowedHosts` option of `createMcpExpressApp()`. Without it, the function's DNS rebinding protection accepts only `localhost`, `127.0.0.1`, and `[::1]` in the `Host` header and answers requests carrying the tunnel's hostname with `403`.

```js
const app = createMcpExpressApp({ allowedHosts: ['localhost', '127.0.0.1', 'abc123.example.com'] });
```

Replace `abc123.example.com` with your tunnel's hostname, then add the tunnel URL to Claude as a custom connector. The tunnel makes your local server reachable from the public internet, so leave authentication on and close the tunnel after testing.